A regulatory statistician wonders whether an AI-written trial forecast will slow her down with definitions she learned years ago, or confuse her with labels nobody in her field uses.

The style guide of Anthropic's Clinical Trial Forecast skill tells Claude to write for a reader with a pharma development or biostatistics background. Standard terms of the trade need no explanation and should be used. The guide names responder difference in percentage points, non-responder imputation, estimand, co-primary, alpha allocation, attenuation and winner's curse. It also names mixture prior, conditional power, Monte Carlo interval, MMRM, retrieved-dropout imputation and tipping-point analysis. What may not appear is the model's own private vocabulary. She can expect her field's shared terms without a primer, and no labels coined during the modelling.